A product manager at a language-tutoring company keeps asking her developer the same two questions about the Claude add-on they handed in: where does it stand, and is there anything to fix? The developer can find both answers in the Claude directory submission portal, which Anthropic announced on September 25, 2026 for submitting plugins (packages of MCP connectors, Agent Skills, or both) to the Claude directory. Its review status and feedback view shows three things. It shows where the plugin is in the review process. It gives the results from the safety scan, which runs as soon as a plugin is submitted. It also lists recommended changes. With that view open, the developer can report the current stage and work through the suggestions.